**Pairing session: Noor shows Tomás how to enroll a Linked billing tester**

Noor and Tomás are working in the Claude Console on an unpublished app that uses Linked billing, the beta feature in which a customer links an organization and pays for the requests the app bills to it. Before launch, only people on the app's **Test users** list can link.

**Tomás:** Can I do this from my own account?

**Noor:** Only if you hold the Admin role in our organization. Testing and publishing need that role, plus an app that's already set up for Linked billing.

**Tomás:** Does Wen need to be an Admin on her side too?

**Noor:** Admin or Billing, in whichever organization she links. Open the app from the OAuth apps page, go to **Settings**, and look under **Who can link** for **Test users**.

**Tomás:** She sent me `Wen+qa@example.com`.

**Noor:** Ask which address her Claude account uses. The capital W is harmless, because case is ignored, but everything else has to match exactly. If the account is `wen@example.com`, the `+qa` version counts as a different address and won't let her in.

**Tomás:** She says it's the plain one. I typed it and clicked **Add**. Are we done?

**Noor:** Click **Save changes**. Additions need that click.

**Tomás:** While I'm here, I'd like to drop Raj from the list.

**Noor:** You can now, since the tab is saved. With unsaved edits on **Settings**, the Console won't remove a saved test user until you choose **Save changes** or **Discard**. A removal takes effect when you confirm with **Remove**, with no save afterward. It also ends every connection to the app that Raj approved, so check with him first.